**Is there an extra fee when an agent fans out to many agents?**

A developer estimating the cost of a large task, such as a review of hundreds of contracts, doesn't need to add a fee for the fan-out itself. In Claude Managed Agents, the charge comes from tokens: each agent's tokens are billed at its model's rates, like any other tokens in the session. Those model requests are also counted against the session's budget. The fan-out is called a workflow run, part of the dynamic workflows beta, and starting one has no separate price.